Mei maintains a documentation site and has an agent, built with the Claude Agent SDK, that edits pages for her. She would like a running record of what each tool returned, and she wants the site preview refreshed after an edit. Today she rebuilds the preview by hand when she notices that files have changed.

The `PostToolUse` hook fits both wishes. A hook in the Agent SDK is a callback tied to a specific point in the agent loop, and `PostToolUse` fires after a tool returns. Auditing outputs and triggering side effects are its common uses, so Mei's record is the audit and her preview refresh is the side effect. Because it fires once the tool has already run, stopping a call in advance belongs to a different event, `PreToolUse`. Both the Python and TypeScript SDKs support `PostToolUse`.